**Going beyond the types in the Anthropic TypeScript SDK**

The types in the Anthropic TypeScript SDK describe the documented Claude API. They don't confine the library at runtime, and three kinds of undocumented surface remain reachable: endpoints, request parameters and response properties.

An endpoint without a typed method can be called through the client's HTTP verb methods, such as `client.get` and `client.post`. These calls still honor the options set on the client, retries included.

```typescript
await client.post("/some/path", {
  body: { some_prop: "foo" },
  query: { some_query_arg: "bar" }
});
```

A parameter missing from the type definitions needs only a compiler directive. Placing `// @ts-expect-error` above it silences the type error, and the SDK performs no runtime check that the request conforms to its type.

```typescript
client.messages.create({
  max_tokens: 1024,
  messages: [{ role: "user", content: "Hello, Claude" }],
  model: "claude-opus-5-6",
  // @ts-expect-error baz is not yet public
  baz: "undocumented option"
});
```

Where such a parameter ends up depends on the HTTP method. It normally lands in the query of a `GET` or in the body of a `POST`. Two cases lose it without any error: `DELETE` requests, and calls that have no query or body parameters of their own, for instance `client.messages.batches.retrieve()`.

Responses are handled just as loosely. Extra properties that the API returns are neither validated nor removed, so they are present on the response object. To read one, either apply `// @ts-expect-error` at the point of access or cast the object to a type that includes the property.